The organization-level MCP connector setting in the Claude Console affects Claude Managed Agents (beta) sessions that already exist, without ending them. Once an admin turns the connector off, those sessions continue, but their Model Context Protocol (MCP) tools are gone. At the start of each turn, a session emits one `mcp_connection_failed_error` for each of its MCP servers. Amazon Bedrock does not have this Console setting.